A Claude for Legal plugin needs both detailed steps for each individual task and protections that span the whole plugin, so its instructions are split into two layers. Shared guardrails and the practice profile form a wide safety net at the plugin level, kept in `<plugin>/CLAUDE.md`. The step-by-step account of what a single skill does is a narrow scaffold for that task, kept in `<plugin>/skills/<skill>/SKILL.md`. Every plugin in anthropics/claude-for-legal carries both.